**Claude in Chrome on Enterprise plans**

Claude in Chrome starts out turned off on Enterprise plans. An admin can switch it on, and can also restrict it to approved domains. Anthropic stated this default in its announcement that the Claude in Chrome side panel is now a Claude Cowork session, where it also listed availability for the Ultra, Max, Team, and Pro plans.